# Worked example: binding a customer's Azure key with `anthropic_external_key`

Suppose an organization uses the Anthropic Terraform provider to register an encryption key that one of its customers holds in Azure Key Vault. The values in angle brackets and braces are placeholders.

```terraform
resource "anthropic_external_key" "example_external_key" {
  display_name    = "<display_name>"
  user_profile_id = "<user_profile_id>"
  provider_config = {
    azure = {
      tenant_id = "<tenant_id>"
      key_name  = "<key_name>"
      vault_uri = "https://{vault-name}.vault.azure.net"
    }
  }
}
```

Only `provider_config` is required. It gives the key provider's identity and auth coordinates, here through `azure`, with `aws` and `gcp` as the other nested options. Of the optional top-level arguments, the example sets `display_name` (a human-friendly name) and `user_profile_id`, and leaves out `geo`.

Inside `azure`, `tenant_id` holds the Azure AD tenant ID and `key_name` holds the key's name within the vault. The `vault_uri` is the Key Vault data-plane URI, whose other accepted form is `https://{hsm-name}.managedhsm.azure.net`. Because `client_id` is absent, Anthropic's multitenant app is used. That field would be added only if the customer's directory used a single-tenant app registration.

The key belongs to a customer, so `user_profile_id` has to be present. A user profile stands for one of the organization's customers, and the field may be dropped only for the organization's own key. With the binding in place, the key can attach only to a Workspace having the same user profile, and the binding is fixed. Had the field been left out, the key could not attach to any Workspace that has a user profile, and the ID could not be added later.